A session tools update is the first step in recovering a Claude Managed Agents session that emitted `session.error` and went `idle` over a web tool setting that had become invalid. The full sequence is:

1. Correct the `web_search` or `web_fetch` setting through a session tools update.
2. Update the agent as well, so that new sessions get the corrected setting.
3. Send a new `user.message` to the session.

The session does not retry by itself after this error.